ZDR, short for zero data retention, does not depend on the `speed` value in a Claude Messages API request. Fast mode, which a request selects with `speed: "fast"`, is not a separate endpoint. It is the same Messages API endpoint served with faster inference, so ZDR applies whichever speed setting is in use. Fast mode's ZDR status is "eligible", and that eligibility comes with restrictions for Covered Models.